**Once an outcome run in Claude Managed Agents finishes, does the transcript disappear? And is ZDR an option?**

The transcript stays. Sessions in Claude Managed Agents (beta, header `managed-agents-2026-04-01`) are stateful resources, and a session's transcript persists until you delete it. Reaching the outcome, meaning the target result that the agent iterates toward, does not remove anything. As for zero data retention (ZDR), outcomes are not eligible. One exception exists: self-hosted Managed Agents under Legacy ZDR. Outside that arrangement, treat an outcome session as stored data, and delete it yourself when you no longer want the transcript kept.